**Timeline of an incremental setup command**

Build Configuration Incrementally is an advanced pattern for Claude Code slash commands, described in the interactive-commands reference of the plugin-dev plugin's command-development skill (anthropics/claude-plugins-official). It spreads questions from the AskUserQuestion tool, which asks the user multiple-choice questions, across four phases. The example's frontmatter is:

```markdown
---
description: Incremental configuration builder
allowed-tools: AskUserQuestion, Write, Read
---
```

**Phase 1, core settings.** The command asks for the core settings and saves them to `.claude/config-partial.yml`.

**Phase 2, review.** The user sees the core settings together with the further settings that each choice requires, in the form "[Setting A] (because you chose [X])". The command then asks "Ready to continue?"

**Phase 3, detailed settings.** New questions are based on the Phase 1 answers, and the results are merged with the core settings.

**Phase 4, final review.** The command presents the complete configuration and asks for confirmation:

```markdown
Question: "Is this configuration correct?"
Options:
  - Yes (Save and apply)
  - No (Start over)
  - Modify (Edit specific settings)
```

A user who wants to change one value can choose Modify, while No restarts the setup and Yes saves and applies the result.

For the questions written into any phase, the reference's five question-design practices are the guide. It asks for unambiguous wording, a concise header, helpful options (clear labels, with descriptions that explain trade-offs), an appropriate count of options and questions, and a logical order in which the questions flow naturally.